**Q: Something went wrong in my Claude Code session and Claude drafted a feedback report. Did it get sent without me? And can I switch this off?**

A draft is left for you to review and send. The feature comes from the `SendFeedback` tool, which Claude Code 2.1.247 (August 26, 2026) added. When something goes wrong in a session, Claude can use the tool to draft a feedback report. You then open `/feedback`, review the draft, and send it from there.

Despite the tool's name, Claude's part is the drafting, and the review and sending are yours. To stop these drafts, turn the feature off with the `feedbackDrafts` setting, which was introduced as the off switch in the same release note.